**Q: Am I right that the weekly memo in Anthropic's Research Desk workshop also updates the agents' shared memory, rather than only producing a report?**

Yes. In the Research Desk workshop, a Claude Managed Agents sample in `anthropics/cwc-workshops`, the scheduled memo run does three things. It checks the watchlist for SEC filings newer than the desk's existing notes, refreshes the memory store (the desk's long-term knowledge, mounted into sessions as a filesystem) for anything new, and writes a weekly memo to `/memos/`.

You read the memo in the console's **Memory** tab. The **History** view in that tab shows every note written by every analyst across every run.